**The `fraud-detection` skill**

`fraud-detection` is a payer skill in Anthropic's Claude for Healthcare plugin that performs FWA detection, where FWA stands for fraud, waste and abuse. It combines three parts: a deterministic sweep using 22 detectors, adjudication by a large language model (LLM), and packets for investigators. The plugin is experimental, and its README says it should not drive coverage decisions without qualified human review.